**Is offering EFS limited to Claude Platform itself?**

*My understanding was that you can only offer Enterprise Frontier Safeguards to customers if your traffic runs directly on Claude Platform. Ours doesn't. Are we out of luck?*

Not necessarily. A company can also offer Enterprise Frontier Safeguards (EFS) to its customers on two other platforms: Claude Platform on AWS and Claude Models on Google Cloud (Anthropic managed). Setup there isn't the same as on Claude Platform, though. An approved company doesn't request access to EFS. Its admin accepts the terms through the Verification Portal, and then the Anthropic account team provides the remaining setup steps. Several other tasks also go through that team, including EFS for your own staff's work and setting up a customer's own bucket and key.